**A user installs a plugin twenty turns into a chat. How do I give Claude its tool and keep the earlier thinking valid?**

Use two steps on the Claude API. First, append the tool's definition to `tools` with `defer_loading: true`. That is safe for preserved thinking while the tool is unreferenced. Second, announce the tool with a `tool_addition` block inside a `role: "system"` message appended to the conversation.

Never append a regular tool. The prefix check, which confirms that everything before a replayed `thinking` block is unchanged, treats that as `tool_set_changed`. Also check your model: `tool_addition` depends on mid-conversation system messages, and some models, Claude Sonnet 5 for example, don't accept them.